Cyera's legal team launched a Claude Cowork plugin with 20 playbooks on day one, according to Anthropic's case study of the cybersecurity company. The plugin pre-reviews inbound vendor NDAs (non-disclosure agreements). It assesses each one against Cyera's positions, checking whether the terms overstep or run too weak, and then drafts response bullets. A lawyer reviews those bullets and sends them.